**Where to save plugin configuration files so Claude Code finds them**

A Claude Code plugin author can have components picked up without declaring paths by saving each one where Claude Code looks by default. Relative to the plugin root, MCP server definitions go in `.mcp.json`, LSP server configurations in `.lsp.json`, hook configuration in `hooks/hooks.json`, and the array of monitors in `monitors/monitors.json`. The manifest, which a plugin may omit, belongs at `.claude-plugin/plugin.json`. These defaults apply as long as the manifest names no other location, and together they form part of the plugin's standard layout.